**Even a quick number in chat gets vetted**

Mentioning an eval score casually in conversation feels lower-stakes than publishing a report, yet the same bar applies. For an eval of a Claude-powered app, a figure is shown only after all rows and all metrics have been inspected for missing or unbelievable values, for example a `latency_s` of `0.0`. Chat messages, the `metrics.md` file and the `report.html` page are all covered. The standard that each value must meet in this sanity check is summed up as "present and plausible."